**Troubleshooting Claude Code hooks on the `Agent` tool**

The `Agent` tool spawns a subagent. A PreToolUse hook sees the request in `tool_input`: `prompt` (the task), `description` (a short summary of it), `subagent_type` (the kind of specialized agent, for example `"Explore"`), and optionally `model`, an alias such as `"sonnet"` that overrides the default. A PostToolUse hook sees the outcome in `tool_response`.

**Symptom: `content` holds a short note, not the subagent's report.**
The subagent ran with the `SubagentHandback` tool, which Claude Code provides in auto mode. On Claude Code v2.1.271 or later, such a subagent sends its report through that tool, and the `completed` result keeps only a note about the hand-back. Add a PreToolUse or PostToolUse hook that matches `SubagentHandback`, then read `tool_input.message`.

**Symptom: `resolvedModel` disagrees with the `model` that was requested.**
The two fields answer different questions. `model` is the request, while `resolvedModel` on a `completed` response is the model that the subagent started on. They can diverge when `availableModels` or another override applies.

**Symptom: a background subagent's `resolvedModel` is not its starting model.**
When `status` is `"async_launched"`, the field reports the model in use at the moment the agent moved to the background. Any swap that took place before that moment shows up in the value.

**Symptom: `modelsUsed` is absent.**
Claude Code sets this array only after a mid-run model swap. When it is present, as in `["claude-sonnet-4-5", "claude-haiku-4-5"]`, the entries follow the order of use and back-to-back repeats of one model collapse into a single entry.